**Custom images for `cma-sandboxes`, step by step**

The `cma-sandboxes` Helm chart for self-hosted Claude Managed Agents (beta) on Kubernetes accepts images you build, under these steps:

1. Build both images from the repository at the release's tag. Building the sandbox image alone is not the procedure.
2. Push them to your registry as `cma-dispatcher` and `cma-sandbox`, using the chart's version as the tag.
3. Set `image.registry` to that registry.
4. If you pin image digests, pin the digests of the images you built.